The `rbac_group_id` filter of the Claude API's `GET /v1/organizations/analytics/connectors` (Claude Enterprise plan, `read:analytics` scope) limits connector usage to an RBAC (role-based access control) group. It takes the tagged id, `rbac_group_...`, as emitted in responses and by the spend-limits API, or a bare group UUID. Matching uses time-of-usage attribution: a user matches if they held the group at any point during each covered UTC day.

```
GET /v1/organizations/analytics/connectors?date=2026-06-10&filter[]=rbac_group_id:{id}
```